**Meeting preparation with Claude for Financial Advisors**

Claude for Financial Advisors prepares an advisor for a meeting by pulling the client record, open items, portfolio and plan snapshot from connected systems into one prep document. Anthropic says the document can be read in 10 minutes. Its example prompt uses the `/pre-meeting` command:

```
/pre-meeting the Ostrelbys, Q3 check-in, tomorrow at 10am. Pull their record and open tasks from Wealthbox, performance from Addepar and the plan snapshot from MoneyGuide.
```